**Shortening how long Claude Code keeps sessions for all projects**

To have sessions kept for less time across all projects, the shorter period belongs in `~/.claude/settings.json`. Putting it in a single project's settings used to affect other projects too, but the January 6, 2027 release, Claude Code 2.1.361, ended that, so other projects' sessions are not removed sooner because of it. The setting involved is `cleanupPeriodDays`.